**Pages opened in the system browser**

The system browser handles some pages that Claude Desktop on 3P opens, as in certain sign-in flows. Those pages follow the browser's own proxy settings, which normally track the operating system. To pin the proxy for them, use the browser's own policy, for example the `ProxySettings` policy in Chrome or Edge, or use the device's network profile.